# Worked Example: From Download to a Pixel Pet on the M5Stack Cardputer

This example follows one participant through the Makers Station instructions from Code w/ Claude 2026, ending with a project of her own choosing.

She starts by fetching the project files from the Makers Station GitHub repo onto her laptop. Next she connects her M5Stack Cardputer to the laptop using the USB-C cable. With the device attached, she launches Claude Code and points it at the folder she just downloaded. On-screen prompts appear, and by following them she flashes the pre-made projects, that is, loads them onto the Cardputer.

Her next step is to explore those projects on the device itself. The instructions then give her three directions for further work with Claude Code: she can iterate on a project, extend one, or build something new.

She decides to build something new and looks at the ideas that the Makers Station page suggested for the Cardputer. One is a magic 8-ball that answers when shaken. Another is a pocket weather report. The third is a pixel pet that wiggles while Claude is thinking. She picks the pet and describes it in Claude Code, leaving the 8-ball and the weather report as candidates for a later build.